**The field is called `subject_prefix`, so I should enter just the start of my SPIFFE ID, like the trust domain?**

Not if you want to limit access to a single workload. For one Idira Secure Workload Access (SWA) workload, the Claude federation rule in Workload Identity Federation sets `subject_prefix` to the full SPIFFE ID and `audience` to `https://api.anthropic.com`, both inside `match`:

```json
{
  "name": "swa-prod-my-service-account",
  "issuer_id": "fdis_...",
  "match": {
    "subject_prefix": "spiffe://prod.example.com/k8s-nodegroup/ns/my-namespace/sa/my-service-account",
    "audience": "https://api.anthropic.com"
  },
  "target": {
    "type": "service_account",
    "service_account_id": "svac_..."
  },
  "workspace_id": "wrkspc_...",
  "oauth_scope": "workspace:developer",
  "token_lifetime_seconds": 600
}
```

Replace the `fdis_...`, `svac_...` and `wrkspc_...` placeholders with your issuer, service account and workspace IDs. You can enter the rule in the Claude Console wizard or send it to the Admin API.